**`InputRequiredResult.inputRequests` and `inputResponses` in MCP sampling**

`InputRequiredResult.inputRequests` carries a tool-enabled `sampling/createMessage` request from server to client in Model Context Protocol (MCP) version `2026-07-28`. Sampling is the way a server asks the client's LLM for a generation. `inputResponses` carries the LLM's result in the other direction: the client retries its request, for example a `tools/call`, and puts the result inside `inputResponses` on that retry. Tool-enabled requests may only go to clients that declared `sampling.tools`. The same protocol version deprecates sampling, and new implementations SHOULD NOT adopt it.